`ConnectorRequests.Get` and `ConnectorRequests.List`, both under `client.Beta.Organization`, are the beta methods in the Anthropic Go SDK for reading connector requests. `Get` takes a `directoryConnectorID`, calls GET /v1/organizations/connector_requests/{directory_connector_id} and returns `*anthropic.BetaConnectorRequest`. `List` calls GET /v1/organizations/connector_requests and returns `*pagination.PageCursor[anthropic.BetaConnectorRequest]`. Below, `client` is the SDK client and `ctx` is a `context.Context`:

```go
var getParams anthropic.BetaOrganizationConnectorRequestGetParams
request, err := client.Beta.Organization.ConnectorRequests.Get(ctx, directoryConnectorID, getParams)

var listParams anthropic.BetaOrganizationConnectorRequestListParams
page, err := client.Beta.Organization.ConnectorRequests.List(ctx, listParams)
```